`no_proxy` is set by Anthropic Sandbox Runtime (srt) on Windows (alpha) when loopback is open, meaning `network.allowLocalBinding` is on and the install used `--allow-loopback`. The value is:

```
no_proxy=localhost,127.0.0.1,::1
```

The variable is set in lower case only, like the other proxy variables. With it, proxy-aware clients connect to local servers directly, and those requests bypass the sandbox's filtering proxy.